One stream per API call, many events per stream: that is how Claude's Go SDK organizes output from a streaming tool loop. The code mirrors it with a `range` inside a `range`, and each has its own `err` value to check, so a single test at the top is not enough. The method that starts the iteration is `AllStreaming`, called with a context on a beta tool runner made by `NewToolRunnerStreaming`.

```go
ctx := context.Background()
// ...
for events, err := range runner.AllStreaming(ctx) { // per API call
	if err != nil {
		log.Fatal(err)
	}
	for event, err := range events { // per event
		if err != nil {
			log.Fatal(err)
		}
		fmt.Println("event:", event)
	}
}
```